Reviewing Claude's security settings for chat, Cowork, and Claude Code can be done on one page instead of setting by setting. There, a security team sees each control's current value next to Anthropic's recommended value, where one exists, and follows a link to change the setting. New and recently changed settings are identified too. This page, found in Organization settings, is the Claude Enterprise security center, which Anthropic announced as a beta on November 5, 2026.